# Design note: what survives a reload in the MCP Inspector web client

Reloading the web client of the MCP (Model Context Protocol) Inspector involves two pieces of state: the session token that authorizes calls to the backend, and the connection to the MCP server.

**The token.** The browser app has three sources and tries them in a fixed order. First comes `window.__INSPECTOR_API_TOKEN__`, a value injected into `index.html` on every page load. That injection is the reason a bookmark, or a reload of the bare URL, still works. Second is the query string `?MCP_INSPECTOR_API_TOKEN=...`, as in the URL that the launcher prints. Third, `sessionStorage` serves as a backstop.

**The connection.** The backend holds each connection open as a *session*, so the connection does not vanish the moment its tab does. Once a tab reloads or closes, the backend waits 60 seconds, which lets a reload or an OAuth redirect reclaim the session. If nothing does, the backend closes the session, and a stdio server process behind it ends too.

**The consequence.** Sessions can exist with no tab showing them, and a session's server can crash. **Active Sessions** makes these visible by listing every session that the backend holds, across all tabs, so that one can be ended while the Inspector keeps running. Its button, **Active sessions**, sits in the header just to the left of **Client settings**. For each session it reports the server and session ID, the transport, the status, when it was created, when a tab last attached, and how many events are waiting for a tab to collect.